**Transcript sharing from a Claude Code survey prompt**

Claude Code survey prompts, such as the session quality survey, can ask whether you want to share your session transcript. When you agree, Claude Code uploads the transcript to Anthropic. Three situations change that behavior, and in each one Claude Code saves a local archive in place of the upload: when you use a third-party provider, when the session runs through a Claude apps gateway, and when no Anthropic credentials are available.